Lena organizes training for a genomics department and has to describe an AI course in next month's newsletter. She needs an outline of what it covers and in what order.

AI Fluency for Scientists (beta) on Claude Academy is arranged in six sections:

1. Lay the groundwork
2. Give AI the context and goals it needs
3. Build good habits for working with AI
4. Learn to work agentically
5. Find the edge of Claude's evolving capabilities
6. Set benchmarks for the progress that matters to you

The path begins with a plan for collaborating with AI, moves through lasting context and seven working habits, and then covers handing over whole workflows. It finishes with a first-hand sense of how far AI can go today and a personal benchmark for judging new models. Lena can note that the course is in beta.